**Q: Our Claude Desktop config comes from a bootstrap server, so I added `deploymentMode` to the server's response. Devices don't seem to care. Also, what happens if I typo the value?**

Claude Desktop ignores `deploymentMode` when it arrives in a bootstrap response. The key, which restricts a device to third-party inference (`3p`) or to standard Claude Desktop (`1p`), belongs in the managed source, such as the MDM profile that already carries your bootstrap keys. Move it there, and confirm that the devices run Claude Desktop 4.16336.0 or later, which the key requires.

A misspelled value is treated as `3p`. If you meant `1p` or `any` and mistyped it, the device behaves as though you had restricted it to third-party inference.